**A 400 after moving an executor from version 5.1 to 5.2**

Suppose a Claude API request uses the beta advisor tool with `claude-fable-5-1` in the tool's `model` field, so that Claude Fable 5.1 advises the executor (the model the request runs on). That pairing is valid for a `claude-fable-5-1` executor, but it returns a 400 once the top-level `model` changes to `claude-fable-5-2` or `claude-mythos-5-2`. Swapping in `claude-mythos-5-1` fails too. The two 5.2 executors take advice from two models only, so the fix is to set the advisor to `claude-fable-5-2` or `claude-mythos-5-2`.